A developer at a publishing house splits manuscript intake into parallel pieces. Some are simple, like finding the word count stated in a cover letter. Others need a judgment call, like whether a synopsis matches an imprint's style. She isn't sure one model should handle both kinds.

With subagents on the Claude Messages API, each piece is its own request with its own `messages` array, so she can pick the model by subtask. Haiku 5.5 suits simple lookups because of its speed; the Claude Cookbook's November 2026 latency demo used it for three claim-record lookups under an Opus 5.5 orchestrator. Subtasks that need greater judgment may call for a larger model. The cookbook's authors expect subagents on a larger model to still cut latency, because part of the gain comes from running the pieces in parallel, though their demo measured only Haiku 5.5 subagents.